Mei built an assistant for a marketing agency and gave it twenty long playbooks by pasting all of them into the prompt. Each conversation starts with a huge context, although most conversations use only one playbook.

Packaged as Agent Skills, each playbook becomes a folder with a `SKILL.md` file. After discovering and parsing skills, a client discloses them: it tells the model what skills exist without loading their full content. This is tier 1 of progressive disclosure, the three-tier loading strategy that every skills-compatible agent follows.

Tier 1 is a catalog of each skill's name and description, loaded at session start at roughly 50-100 tokens per skill. The full `SKILL.md` body loads in tier 2, when a skill is activated. Scripts, references and assets load in tier 3, when the instructions reference them. Mei replaces the pasted playbooks with a twenty-entry catalog.